Learning material for Claude was once divided among different sites. Someone looking for a course went to a separate course site, while the remaining material was scattered over claude.com and Anthropic's docs. That arrangement describes the period before Claude Academy, the site at academy.claude.com that now lets people learn Claude and AI in one place.